Aiko's parser crashes after she retires a project space: it assumed that every value in the reply was a plain string, and two of them are not.

She is calling Archive Workspace in the Claude API (`POST /v1/organizations/workspaces/{workspace_id}/archive`), which returns a Workspace object. In the example response, `data_residency` and `tags` are both nested objects:

```json
{
  "data_residency": {
    "allowed_inference_geos": "unrestricted",
    "default_inference_geo": "global",
    "workspace_geo": "us"
  },
  "tags": {
    "env": "prod",
    "team": "platform"
  }
}
```

The `data_residency` example holds three keys: `allowed_inference_geos` set to `"unrestricted"`, `default_inference_geo` set to `"global"` and `workspace_geo` set to `"us"`. The `tags` value is a set of key-value pairs, here `env` and `team`. Aiko changes her parser to read both fields as objects.